**The developer role for logins in the Anthropic Terraform provider**

At least a developer role is required for a login to create, change or destroy Claude Managed Agents agents, deployments, vaults, vault credentials or environments through the Anthropic Terraform provider on the Claude API. A login acts with your own role. The role can be held in the organization or in the workspace that the login acts in, and in that workspace Workspace Limited Developer also counts. A lower role, such as user or billing, allows reading these resources, while the API refuses changes to them.